**Q: My MCP client makes up its own task IDs. If it accidentally reuses one, the server always rejects it, doesn't it?**

Not always. In SEP-1686, the Tasks proposal for the Model Context Protocol (created 2025-10-20), the rejection is conditional: it applies only if the receiver, the side executing the task, validates task ID uniqueness. A receiver that does validate answers a request whose `taskId` was already used for a different task with JSON-RPC error `-32602` (Invalid params):

```json
{
  "jsonrpc": "2.0",
  "id": 73,
  "error": {
    "code": -32602,
    "message": "Task ID already exists: 786512e2-9e0d-44bd-8f29-789f320fe840"
  }
}
```

Your client can't count on that check, so it should generate unique IDs itself. SEP-1686 is the historical record of the experimental feature in the `2025-11-25` specification, without later changes.